**`client.beta.organization` doesn't exist in my Anthropic SDK install**

*A teammate's script uses it to manage workspaces, but on my machine that accessor is missing. Is it limited to certain languages?*

Language isn't the limit, so check your release date. The Admin API, which manages your Anthropic organization (members, workspaces, API keys and more), is available in every Anthropic SDK under `client.beta.organization`, in releases from August 26, 2026 on. If your install predates that, upgrade it.

The `ant` command-line tool exposes the same API under `ant beta:organization`, which is handy for shell work.

One gap remains after upgrading: the legacy reports `GET /v1/organizations/usage_report/messages` and `GET /v1/organizations/cost_report` are not in the SDKs and have to be called with raw HTTP.